Fatima supports three groups at a media company. One must use Claude Desktop only through the company's third-party (3P) setup, one only signed in to Claude.ai, and one may choose at sign-in. She tried sending the choice from the bootstrap server, and nothing changed on any machine.

The right key is `deploymentMode`, an enum available since version 4.16336.0. Its values match her groups: `3p` for the third-party setup only, `1p` for Claude.ai only, and `any` for each person's own choice.

```json
{ "deploymentMode": "1p" }
```

Her attempt failed because of where she put it. The key can be set only in an MDM profile or the local configuration file, and Claude Desktop ignores it in a bootstrap server's response. It is not available in the Admin Console. Versions before 4.16336.0 do not read it, so older installs need an update first.